**How to build the tool catalog for progressive discovery in an MCP host**

In the Model Context Protocol (MCP), progressive discovery means that the host fetches tool definitions but gives them to the model only as needed, usually through a search catalog. These steps cover the catalog's shape and freshness.

1. **Offer several levels of detail.** Let the model ask for names only, names with descriptions, or full schemas.
2. **Group tools by server.** Present each tool under the server it came from, so that the model can reason about related capabilities.
3. **Memoize definitions on the host.** After a definition has been fetched from a server, store it host-side. Putting it back into context later then costs no additional `tools/list` round trip. This store is distinct from what the model currently has in context, so a definition can be cached while absent from the prompt.
4. **Listen for changes.** When a server declares `listChanged: true` for tools, open a `subscriptions/listen` stream with `toolsListChanged: true`. Each time the server sends `notifications/tools/list_changed`, re-index the search catalog.
5. **Honor the caching hints.** Every list result, such as that of `tools/list`, carries `ttlMs` and `cacheScope` hints, and so does every `server/discover` and `resources/read` result. Follow them as the MCP specification's caching utility defines.

Steps 4 and 5 interact in one specific way. A `list_changed` notification overrides the time to live: as soon as it arrives, the cached list counts as stale, even if its TTL has not yet run out.